A `session.status_idled` webhook handler is the place to answer approval requests from sessions that a Claude Managed Agents deployment (beta) starts. No client is attached when a deployment run fires. Two kinds of tool call pause for approval: those under `auto` with no determination, and those under `always_ask`, which is the default for MCP tools. Unless the handler answers such a call, the run waits indefinitely. With async tools enabled, this webhook might not fire for the call, so the events of `running` sessions need checking as well.